# Decision guide: Claude fast mode or the Batch API?

Claude Platform offers one option that buys speed and another that cuts the price of bulk work. They can't be combined, because fast mode is not available with the Batch API.

**Choose fast mode when output speed matters.** It delivers up to 2.5x higher output tokens per second at premium prices, which hold across the full context window, including requests over 200k input tokens. Prompt caching multipliers and the data residency multiplier apply on top of those prices.

**Choose the Batch API for large volumes that can run asynchronously.** Input and output tokens are both discounted 50 percent.

Prices are input / output in USD per million tokens:

| Claude model | Batch | Fast mode |
| --- | --- | --- |
| Fable 5.2, Mythos 5.2 | $4 / $20 | $16 / $80 |
| Fable 5.1, Mythos 5.1, Fable 5, Mythos 5 | $5 / $25 | No price listed |
| Opus 5.6, Opus 5.5 | $2 / $10 | $8 / $40 |
| Opus 5 | $2.50 / $12.50 | $10 / $50 (research preview) |
| Opus 4.8, 4.7, 4.6, 4.5 | $2.50 / $12.50 | No price listed |
| Sonnet 5.6, 5.5, 5 | $1 / $5 | No price listed |
| Sonnet 4.6 | $1.50 / $7.50 | No price listed |
| Haiku 4.5 | $0.50 / $2.50 | No price listed |

On Claude Opus 5.6, a million output tokens costs $10 in a batch and $40 in fast mode.

Check access before choosing a Mythos row. Claude Mythos 5.2, Mythos 5.1 and Mythos 5 are limited to organizations verified through Anthropic's verification programs, such as the Cyber Verification Program. An organization requests access by applying to the program that covers its use case.